Scores missing from an eval report built by the claude-api skill look different in each report type. The full viewer prints dashes in the Eval table's declared metric columns, while the lite report shows an empty column. In the lite case, rule out one other cause: every repetition may have ended with a non-ok `status`. Otherwise both symptoms trace back to the eval runner, whose `grade` output is not in the required `{metric_id: number}` dict form.